Halfway through generating example sentences for 20,000 vocabulary words, a language-learning app's team calls off the bulk Claude job. They plan to throw everything away and begin again next week.

Some of that work may be recoverable. On the Message Batches API, Claude Platform's asynchronous bulk interface, a canceled batch finishes with `processing_status` set to `ended`. It might contain partial results for requests processed before the cancellation. Requests stopped before they could be sent to the model get the result type `canceled` and aren't billed.

After the status is `ended`, stream the results with the Python SDK:

```python
import anthropic

client = anthropic.Anthropic()

for result in client.messages.batches.results(
    "msgbatch_01HkcTjaV5uDC8jWR4ZsDV8d",
):
    if result.result.type == "succeeded":
        print(f"Keep {result.custom_id}")
```

Results can arrive in any order, so match them to words by `custom_id`, the identifier set on each request.